Long workshops keep breaking Hana's note-taking app. Participants sign in at the start, and later their requests fail because their Zoom access has run out. She maintains the backend and wants access renewed before it lapses.

The Zoom plugin's in-client OAuth example (partner-built, in anthropics/knowledge-work-plugins) handles this with middleware, a function that runs before a route's handler. `ensureAuthorized(req, res, next)` checks the stored expiry time. If the token expires within 5 minutes, which is 300000 milliseconds, it calls `refreshTokens(req)`, a helper that trades the refresh token at `https://zoom.us/oauth/token` for new tokens and stores them in the session. It then calls `next()` so the request continues.

```javascript
async function ensureAuthorized(req, res, next) {
  if (!req.session.tokens) {
    return res.status(401).json({ error: 'Not authorized' });
  }

  // Refresh if expiring within 5 minutes
  if (req.session.tokens.expires_at < Date.now() + 300000) {
    try {
      await refreshTokens(req);
    } catch (error) {
      return res.status(401).json({ error: 'Token refresh failed' });
    }
  }

  next();
}
```